**Download File (Claude API, beta Files API)**

Download File is the endpoint in the beta Files API of the Claude API that retrieves a file's content. It uses the HTTP method GET, and its path is `/v1/files/{file_id}/content`. The caller replaces `{file_id}` with the ID of the File whose content is wanted. The path always ends in the segment `/content`, placed directly after the file's ID.

```
GET /v1/files/{file_id}/content
```